To mark where peer-company figures end and the statistics begin in a comps workbook, a single empty row is inserted between them. No extra header row labeled "SECTOR STATISTICS" or "VALUATION STATISTICS" is placed above the statistics. This convention is one of the items on the Excel formatting checklist, optional and meant to be adjusted to the user, in the comps-analysis skill of the market-researcher plugin in anthropics/financial-services.